**Using Claude from South Africa and neighboring countries**

A researcher in South Africa who collaborates with people in Namibia, Botswana, Lesotho and Eswatini can count on everyone being where Anthropic's assistant is offered. Partners in Zimbabwe, Zambia, Mozambique, Malawi or Angola would have access as well. The Claude Help Center article "Where can I access Claude?" includes these Southern African countries among the locations where Claude can be accessed.